Overnight, a survey company's mapping assistant stitches drone photos into site maps in the background. One morning the log shows that the Python loop gave up mid-job, just as Claude was writing a long site summary.

The likely cause is `max_tokens`, a stop reason (the Messages API's explanation of why a response ended) that ends an async tool loop early. Async tools are slow tools that the application runs in the background and reports on later, on the models that support them. Anthropic's Python example loop prints `Claude stopped early: max_tokens` in this case. The fix is to raise `max_tokens` in the loop and run the program again.

The exit needs handling too, since stitching jobs may still be running. Cleanup code should stop their work, add any unsent final results to `messages`, and close each running call with a `tool_result` whose `status` is `failed`.